A property-management startup generates lease agreements on its own server. The files have no web address, yet the developer wants Claude to summarize each one. The Claude Messages API accepts such a PDF inline: the file is encoded as base64 text and travels inside the request itself. It goes in a `document` content block whose `source` has type `base64`, the media type `application/pdf`, and the encoded string in `data`. A `text` block with the question follows. In Python:

```python
import anthropic
import base64

with open("lease.pdf", "rb") as f:
    pdf_data = base64.standard_b64encode(f.read()).decode("utf-8")

client = anthropic.Anthropic()
message = client.messages.create(
    model="claude-opus-5-6",
    max_tokens=1024,
    messages=[{
        "role": "user",
        "content": [
            {
                "type": "document",
                "source": {
                    "type": "base64",
                    "media_type": "application/pdf",
                    "data": pdf_data,
                },
            },
            {"type": "text", "text": "Summarize this lease."},
        ],
    }],
)
print(message.content)
```